`sandbox.credentials` in Claude Code protects credentials that the permission deny rules don't name. It denies reads of the listed files and strips the listed secrets from the environment of sandboxed shell commands. The block matters because, by default, a sandboxed command can read most of the machine, including `~/.ssh` and `~/.aws/credentials`, even though the sandbox by default keeps it away from paths in `Read` deny rules.

```json
{
  "sandbox": {
    "credentials": {
      "files": [
        { "path": "~/.ssh", "mode": "deny" },
        { "path": "~/.aws/credentials", "mode": "deny" }
      ],
      "envVars": [ { "name": "GITHUB_TOKEN", "mode": "deny" } ]
    }
  }
}
```